**Is the fault in the parameters or in the app's setup?**

Forgetting the PKCE challenge, dropping `state`, or naming a `user_profile_id` that isn't active in your organization is a parameter fault, which the PAR (pushed authorization request) and token endpoints of the Claude Platform OAuth beta label `invalid_request`. An app lacking the setup for a request is another matter. Its authorization code stays unspent and its refresh token stays unrevoked; when revocation is the call refused, the route is Anthropic support or your account team. That condition is `unauthorized_client`.